At the manufacturing firm where Osvaldo writes internal tools, the GitHub organization's policies prevent installing third-party apps. He still wants Claude answering questions and making changes on the team's pull requests.

Claude Code Action does not depend on the official Claude GitHub app. A user who prefers not to install it can create their own GitHub App and use that with the action, which gives complete control over permissions and access. The action's setup guide names three situations where a custom GitHub App may be wanted:

- More restrictive permissions than the official app are needed.
- Organization policies prevent installing third-party apps.
- The team is using AWS Bedrock or Google Vertex AI.

Osvaldo's case is the second. He can build the app through the recommended quick setup with a pre-configured app manifest, or configure it manually if he needs custom permissions.